Sign in with Claude, a beta service, takes more than an OAuth app in the Claude Console. Once the app exists, three jobs remain, in order. First, you write the code that sends users to Claude and signs them in. Next, you test it with test users, the only people a new app accepts. Last, you publish the app for Anthropic's review. The code can sit in your app or website, or in your connector. Connector sign-up builds on the steps that an app or website follows.